# Forum answer: "My booking agent needs a new tool at turn 12. Can I just resend the request with it?"

**Question.** My agent runs on the Claude Messages API with prompt caching and thinking. Partway through a chat I want to give it a seat-upgrade tool and tell it to quote prices in euros. Is rewriting `tools` and the system prompt fine?

**Answer.** It has two costs. The cache follows the order `tools` → `system` → `messages`, and an edit invalidates it from the edited level onward, so changing the tools discards the whole cached prefix. The second cost applies to models with preserved thinking: once you have edited the tools, the system prompt or an earlier message, a request that sends thinking blocks back can be rejected with a 400 error.

On a supported model, keep both exactly as you first sent them and append a mid-conversation system message, which is a message with `{"role": "system"}`. Your two changes travel differently:

- **The euro rule** is an instruction, so it goes in as the text of that message.
- **The seat-upgrade tool** goes in as a definition inside a `tool_addition` block. The same block type changes the definition of an existing tool. It requires the `inline-tools-2026-09-15` beta header and a platform that accepts that header, and some cases still cause a cache miss.

Check your model first. Claude Sonnet 5, for one, has no mid-conversation system messages. With a model that lacks them, you can migrate to one that supports them. Failing that, edit the system prompt or tools directly and accept that the cache is invalidated from that level on.